**Q: Which model grades my rubrics in `claude plugin eval`? Can I change it?**

By default, the judge is the model Claude Code uses for background tasks. That judge scores the two grader types that need a model's verdict, `llm` and `baseline`. The `regex`, `tool_used`, `tool_order`, and `file_exists` graders are computed from the transcript and files and don't call a judge at all. To choose the judge yourself, pass `--judge-model` with either `sonnet` or a full model ID:

```bash
claude plugin eval . --judge-model sonnet
```

Run that from the plugin root, where `.` is the plugin being tested. Each judge verdict is a real model call on your account, counted against your plan's usage or your API bill. Plugin evals need Claude Code v2.1.269 or later.